**We log in at `acme.okta.com`, so I was going to enter `https://acme.okta.com` as the issuer for Claude API federation. Good enough?**

The bare domain is incomplete. For Workload Identity Federation between Okta and the Claude API, the issuer URL identifies a particular Okta authorization server, and it follows this pattern:

```
https://<your-domain>.okta.com/oauth2/<auth-server-id>
```

A server with the ID `aus1a2b3c4d5e6f7g8h9` on your domain therefore has the issuer `https://acme.okta.com/oauth2/aus1a2b3c4d5e6f7g8h9`. If you rely on Okta's built-in default server, the path is `/oauth2/default`, which gives `https://acme.okta.com/oauth2/default`. Both are custom authorization servers, the kind that this federation requires.